`network.allowLocalBinding` is a boolean setting in Anthropic Sandbox Runtime (srt), false by default, that lets sandboxed commands use local ports directly. Its effect depends on the platform. On macOS, commands may bind and accept on any local port and connect to `localhost` on any port. On Windows, they may connect to loopback addresses on any TCP or UDP port, and the setting is part of the machine-wide install. Linux ignores it: the sandbox has its own network namespace, whose loopback is always usable and is not the host's.

```json
{
  "network": {
    "allowLocalBinding": false
  }
}
```